**Q: Two endpoints, both with resumption enabled. The plain prose one resumes fine, but the one with an output format sometimes ends with no token. Did I misconfigure it?**

Probably not. Resumable Messages (beta on the Claude API, header `resumption-2026-10-08`) treat some requests differently: one that uses an output format or a strict tool has fewer points at which the turn can pause. It can therefore stop without a resumption token, the value that you would send back to continue.

Build that endpoint to expect this. Check whether `stop_details.resumption` has the type `available`, and when it doesn't, stop resuming and handle the response by its `stop_reason`. If the response stopped inside a block, `content` leaves that block out and can be empty.